**Q: I'm loading organization-level Compliance API activities into one table. Which columns can they all share?**

Activities such as `org_creation_blocked`, `org_data_export_started`, `org_data_residency_updated`, `org_deletion_requested` and `org_directory_resync_started`, all returned by GET `/v1/compliance/activities`, have six fields in common. One is `actor`, which takes one of several shapes, including APIActor, UserActor and UnauthenticatedUserActor. The other five are optional: `type`, `id`, `created_at`, `organization_id` and `organization_uuid`. The two organization fields can also be null, so those columns must accept empty values. Anything beyond these six depends on the activity type, for example `reason` on `org_creation_blocked`, `updates` on `org_data_residency_updated`, or `resync_uuid` on `org_directory_resync_started`.